To avoid storing one more value in its configuration, the team behind a library-cataloging service planned for their callback receiver to download its signing secret at every startup. The idea was to call `GET /v1/webhooks/{id}` on Claude Platform on AWS with a role that holds the AWS IAM action `aws-external-anthropic:GetWebhook`.

That design cannot work. A webhook's signing secret is write-only: `GetWebhook` returns the webhook's metadata and leaves the secret out. The receiver needs the secret kept somewhere on the team's side instead.

`GetWebhook` remains the right grant for a status page or a script that inspects a webhook's metadata, since holding it does not reveal the secret. Replacing a secret is a different operation, `POST /v1/webhooks/{id}/regenerate_signing_secret`, authorized by `RotateWebhookSecret`.